Suppose an application calls several Claude models through the Claude API, say `claude-sonnet-5` for one job and Claude Haiku 5.5 for another, and the maintainer wants to confirm the lifecycle status of each. One Claude Platform page answers that for the whole family of models, so there is no need to open a separate overview for each model. That page is "Model deprecations", located at https://platform.claude.com/docs/en/about-claude/model-deprecations.